During rehearsals, a stage manager's assistant app fields dozens of questions about one play script. Each time, the developer's Python code re-encodes the PDF and ships the whole thing to Claude again.

That happens because a base64-encoded PDF travels inside the Messages API request itself. For a document used repeatedly, or to skip the encoding overhead, the Files API fits better: upload the script once, then point to it by `file_id`, which also keeps request payloads small.

```python
import anthropic

client = anthropic.Anthropic()
with open("script.pdf", "rb") as f:
    file_upload = client.files.upload(file=("script.pdf", f, "application/pdf"))

document = {
    "type": "document",
    "source": {"type": "file", "file_id": file_upload.id},
}
```

The `document` block then goes into each message's `content`. Amazon Bedrock and Claude Models on Google Cloud (Google managed) take base64 sources only, and Microsoft Foundry needs a Hosted on Anthropic deployment for `file_id` sources.